`CMA_SERVER__ID_MARKER` overrides `server.id_marker`, the setting that controls the text placed after the prefix in each ID that a self-hosted Claude Managed Agents server creates. At its default, `local`, a session ID reads `sesn_local_01…`. The value `none` drops that marker and produces `sesn_01…`, which is the form the hosted service uses. In the settings file, the second choice is written as follows:

```yaml
server:
  id_marker: none
```